An engineering manager is writing an internal note for a team that builds training data through Claude. He wants the exact names of the operations that create or change data, so that teammates will recognize them.

In the Adaption plugin for Claude, which connects Claude to an Adaption account, these are the tools for creating and transforming datasets:

- `import_dataset`
- `run_dataset_adaptation`
- `augment_dataset`
- `translate_dataset`
- `localize_dataset`
- `combine_datasets`
- `generate_dataset`

The plugin also has `list_invent_domains`, whose name refers to Invent, the feature that generates synthetic datasets from a natural language description with no seed data.

His note can add that imports come from Hugging Face, Kaggle or Google Sheets and that combining applies to compatible datasets. Adaptation, augmentation, translation, localization and generation spend credits, and each supports an estimate mode that shows the cost before launch.